**Reviewing a coding-agent harness that pauses the parent until each child agent finishes. Should I flag it?**

Flag it. When a coding agent lets Claude Fable 5.1 delegate work to subagents (helper agents that take on delegated work), forcing the lead agent to stop and wait for every one of them is a pitfall. On coding tasks, letting the lead continue while subagents run lowers the average time to completion, at similar quality, token usage, and cost.

A useful review comment would ask for a start tool that returns immediately, delivery of results in later `user` messages, and a separate tool for waiting. Note in the review that Claude Fable 5.1 still often waits anyway, so the gain shows up as an average across runs.